"Why is my Claude cap $500 when I never asked for one?" is a common ticket at a software reseller, and the support bot's developer wants to answer it automatically.

`GET /v1/organizations/spend_limits/effective`, part of the Spend Limits API for Claude Enterprise, returns one row per current member in `data`, plus a top-level `next_page`. It requires an Enterprise Admin API key with the `read:spend_limits` scope.

```json
{
  "scope": { "type": "user", "user_id": "user_01AbCdEfGh" },
  "actor": {
    "type": "user_actor",
    "user_id": "user_01AbCdEfGh",
    "name": "Jane Smith",
    "email_address": "jane@example.com",
    "deleted": false
  },
  "amount": "50000",
  "currency": "USD",
  "period": "monthly",
  "source": { "type": "seat_tier", "seat_tier": "enterprise_standard" },
  "spend_limit_id": "spl_01XyZaBcDeFgHiJkLmNoPq",
  "period_to_date_spend": "31402.5"
}
```

The bot can find the asker through `actor`, report `amount` and `period_to_date_spend` (both in cents for USD), and explain the cap from `source`. In this row the limit was resolved from the `enterprise_standard` seat tier.